**I spend half my week compiling status updates and pinging people for sign-offs. Can Claude take any of that over in Slack?**

Yes. Claude Tag, which you address as `@Claude` in Slack, can track a project from the project's channel. It pulls status, and it posts project digests, meaning summaries of where the work stands, that nobody has to compile by hand. It also follows up on items waiting for approval, such as contracts, design reviews, and pull requests, and stays on them until they close. This use is aimed at anyone who runs a project from a Slack channel and wants the team to get updates without having to ask for them.